To see how far Claude has got with a bug fix, a team member can look at the first reply that Claude left in the bug report's thread. That reply is a checklist, kept up to date while Claude works, and a further message follows once the job is done. Claude Tag, the product that brings Claude into a team channel, reports progress on bug fixes this way.